The founder of a small materials startup has a mixed list for the week. He needs to identify specialists worth contacting, read up on three competing firms, and find scholarly work on a coating technique. He wonders whether each task calls for a different add-on to Claude, or whether one could handle the whole list.

The Claude marketplace listing for the Exa Deep Research plugin names all three kinds of work. According to the listing, the plugin "Provides MCP tools and research skills for comprehensive web search, people discovery, company research, academic papers, and more."

His tasks line up with that description. Finding specialists falls under people discovery, studying competitors falls under company research, and the coating literature falls under academic papers. The listing also names comprehensive web search for broader questions. He can read the description at claude.com/marketplace/plugins/exa.